A board-game publisher runs a rules-explainer bot in one workspace and a box-copy generator in another. After a data-settings change on the first, records of Anthropic staff views can be collected for it. The developer wants to pause them there and wonders why the second workspace has none.

Those records come from Access Transparency, which reports each covered view of your data by someone at Anthropic as an `anthropic_access` event. With Enterprise Frontier Safeguards (EFS) or Enterprise Data Controls (in beta on Claude Platform), it switches on automatically, and there is no way to switch it off, so pausing isn't possible.

Activation happens one workspace at a time. The box-copy workspace gets no records from the change to its neighbor. Other workspaces are recorded only if Access Transparency is on for the entire organization.